Before any subagent is touched, the current system needs a score, drawn from existing evals with gaps filled, or from a new eval if none exists. Next, subagents that always run together get merged. Last, each one left becomes a skill and tools inside the main agent, singly and with a comparison, except those earning their own context, which stay and are called as tools. These stages are named Measure, Combine and Fold, and they make up the method of Anthropic's single agent loop kit (anthropics/single-agent-loop-kit).